Keeping a long-lived secret scoped to one machine, with no global export, is worthwhile for the workspace API key that authenticates Claude Code to Claude Platform on AWS, since that key calls for the same care as every other production credential. A convenient place for the `ANTHROPIC_AWS_API_KEY` value is the `env` block of the Claude Code user settings file.